A data analyst named Tomasz is copying grades by hand out of a spreadsheet whose cells mix a verdict and a number in one string, such as a bracketed PASS followed by a score in parentheses. The Claude Cookbook guide "Summarization with Claude" (August 7, 2024) automates this for the output of Promptfoo, the open source LLM evaluation toolkit. A Python function splits each cell of `data/results.csv` into a PASS/FAIL label and a float:

```python
import re

def extract_result(text):
    match = re.search(r"\[(PASS|FAIL)\]\s*\((\d+\.\d+)\)", str(text))
    if match:
        return match.group(1), float(match.group(2))
    return "UNKNOWN", 0.0
```

Cells that don't fit the pattern come back as `"UNKNOWN", 0.0` rather than raising an error. The guide applies the function to every column from the third onward and stores the two parts in new columns ending in `_result` and `_score`.